Larisa Cavallaro, AI Automation Engineer at Zapier, said that trust in Claude Cowork's output is task-dependent. People relax the review loop for familiar work, she explained, but keep review for novel or high-stakes work. She also ranked common errors: after underestimating scope, the second mistake people make is being vague about the output. According to Cavallaro, telling Claude exactly what you need to do with the result, and not just what to produce, returns something far more useful than expected.